An old helper function in a PHP sports-league newsletter generator sleeps for exactly three seconds whenever Claude answers with "too many requests", then sends the call again. The developer who inherited it suspects the number was a guess and wonders what the right wait would be.

The Anthropic PHP SDK already spaces out its own retries. After a retryable failure, such as a 429 Too Many Requests response, a timeout or a 5xx server error, it looks for a `retry-after` header in the response and waits as long as that header says. Without the header, it falls back to a short exponential backoff, meaning pauses that grow from one attempt to the next. By default the SDK retries up to two times, so the hand-written sleep can go. If more attempts are wanted, `RequestOptions::with(maxRetries: 5)`, passed as `requestOptions:`, raises the count.